A developer behind a grant-writing assistant on the Claude Messages API reads her feed of Anthropic staff-access records and asks a skeptic's question: these entries come from Anthropic's own servers, so how would she notice one being altered or removed later?

Access Transparency events, available to eligible customers through the Compliance API Activity Feed, are tamper-evident by way of the organization's transparency log, which is in beta. The transparency log is an append-only, signed record, and her organization can verify it independently of Anthropic's serving systems. She can therefore check events against the log rather than trusting the feed alone.

Timing sets the limit. An event is committed to the log when it is recorded after the organization's transparency log was created. For `anthropic_access` activities recorded before that point, she shouldn't expect a matching log entry.